**Why a paying Claude user has to wait before deleting**

A person who pays for Claude and decides to delete the account today cannot finish the job today if the subscription period is still running. Deletion can proceed only after the subscription lapses, which happens when the user has cancelled it in Billing settings and the current period has reached its end. This waiting requirement applies to accounts on the paid consumer plans, Claude Pro and Claude Max.